**New to Argo CD here. The sync for our Claude Enterprise MCP tunnel stopped at the setup stage and left stuff in the namespace. What order do I do things in?**

Read the log before you clean anything up, since the cleanup removes the setup Job and its log with it:

```bash
kubectl -n mcp-tunnel logs job/mcp-tunnel-setup
```

Correct the setup error it shows. Then delete the Job and the other objects that the failed sync left behind:

```bash
kubectl delete job,sa,role,rolebinding,netpol -n mcp-tunnel \
  --field-selector metadata.name=mcp-tunnel-setup
```

After that, start a new sync. If your install has a name other than `mcp-tunnel`, substitute it in both commands.